**Q: What pieces make up Uber's security setup for AI, and how do they connect?**

Philip Martin, Uber's Chief Information Security Officer, named three in an Anthropic interview published October 13, 2026. One is AI Detection and Response (ADR), the product Uber open-sourced to gather real-time telemetry and take real-time action in the agent harnesses it deploys. Another is Enterprise Frontier Safeguards, which Uber worked on with Anthropic's team. Martin said he expects them to feed into ADR as a data source: "I think we'll see Enterprise Frontier Safeguards feed into ADR." The third is Uber's LLM gateway, which builds a perimeter and controls how AI is used within Uber. Together, he said, these make up Uber's overall AI security architecture.